**Classroom exercise: four silent traces from a tool-using Claude agent**

Each trace below comes from an agent on the Claude API. A thinking block is a content block that holds Claude's reasoning, effort is the setting to raise or lower when a request needs more or less of it, and a tool loop is the run of tool calls and results within one turn. Explain each trace before reading the solution.

**Trace A.** The user asks for the capital of Peru. The model uses adaptive thinking, and the reply is plain text.
*Solution:* Under adaptive thinking, Claude leaves out thinking when it can answer directly. Of all the causes of a missing block, this is the most probable. Raise effort if such a request did call for more reasoning, but no effort level makes a block certain.

**Trace B.** `tool_choice` names a weather tool, and the response opens with the call.
*Solution:* Forcing a call, by naming a tool or by `any`, puts the call first. Switch to `auto` and describe in the prompt when the tool should be called.

**Trace C.** The agent alters its thinking setting after a tool result, mid-loop. No error appears, and neither does thinking.
*Solution:* The API can silently drop thinking for that request. Make the change between turns.

**Trace D.** The screen shows nothing between tool calls.
*Solution:* On models that write progress updates, those notes arrive as thinking blocks, empty by default. The application has to show progress updates.

**Extra credit.** When should effort go down? When an answer stopped at `max_tokens` because of reasoning that the request didn't require.